**Four mistaken beliefs about Claude agents and SDKs, corrected**

*"A client SDK will run my agent for me."* An Anthropic client SDK is for calling the Claude API yourself. Your code sends each request and deals with each response, and the same is true of the `ant` CLI and of the framework libraries. The agent loop, tool execution, and runtime come from three higher-level products: Claude Code, the Claude Agent SDK, and Claude Managed Agents.

*"The Claude Agent SDK and Claude Managed Agents are two names for one thing."* They place the agent in different locations. An agent built with the Claude Agent SDK runs in a process that you operate. An agent on Claude Managed Agents runs in Anthropic's managed infrastructure.

*"Claude Code is one more API client, like the Python SDK."* Claude Code is an agentic coding tool: you delegate a coding task to Claude through it. Because it brings its own agent loop, tool execution, and runtime, it operates a level above the client SDKs.

*"The client SDKs stop at the Messages API."* They reach further. The client SDKs also cover Claude Managed Agents, so the same language package that sends Messages API requests can work with that product. They cover most of the Admin API as well. The opposite belief, that the whole Admin API is available in the SDKs, is also wrong, since that coverage is incomplete. Confirm that a specific Admin API operation is in your SDK before you plan around it.